**I told Claude in our Slack channel to forget a note it had saved. That means it's erased from Anthropic's side completely, right?**

Not completely. In Claude Tag, when someone in the channel tells Claude to forget an entry, or an Owner deletes entries from a scope's memory files, the entry is removed from what Claude reads and from the memory files view. Claude keeps responding as before, without that note.

Earlier versions of that memory are still stored, though. They remain with the scope, meaning the workspace or channel the memory belongs to, until the scope's data is deleted. For a channel, that happens for example when an Owner chooses **Remove this scope** on the channel's page or disconnects the workspace.